While cleaning up in a second terminal, a mobile developer deleted the temp directory that his Claude Code session was working in. His hook scripts kept firing, but a log they write with a relative path turned up somewhere unexpected.

Claude Code hook handlers run in the current directory with Claude Code's environment. When that directory no longer exists, for example a worktree or temp directory that another shell deleted mid-session, Claude Code runs command hooks (`type: "command"`) from a fallback. It takes the first of these that still exists:

1. the directory the session started in
2. the project root
3. the home directory
4. the system temp directory

To find out which one was used, he checks the debug log, where Claude Code records a warning naming the fallback directory. An absolute path in the script keeps the log in one place either way.